A pest control franchise has technicians' visit notes piling up in a customer portal that nobody can export from. The developer assigned to it assumed that Managed Agents would be the place to plug in a browser-driving class from the Python SDK, and started sketching the design there.

That design needs to change, because the browser and computer use SDK toolsets are not available on Managed Agents. They are in beta on the Messages API, on select models, in the Python and TypeScript SDKs.

The developer supplies a driver, the code that operates the browser, and passes the toolset instance in `tools` to `client.beta.messages.tool_runner`, which runs the agentic loop. The SDK sends each call that passes the configured checks, such as a URL policy for `navigate`, to the driver and builds the `tool_result` from what the driver returns.